The inference provider, the service that answers the model calls of a self-hosted Claude Managed Agents server, receives conversation content on every call. That content is the conversation so far, including prompts, tool inputs, and tool results. The Claude API is the default provider, and you can configure a different one. With Microsoft Foundry configured, the server connects to Microsoft Foundry instead of directly to Anthropic, yet Anthropic still operates the model and processes the calls.